**A preview that covers less than what runs**

When one shell line chains several risky commands, the report shown before approval describes just the first of them. The command itself appears on one line, truncated when it is too long to fit. This is how the Blast Radius mod for Claude Code behaves when it holds a Bash call. Its Proceed button doesn't trim anything to match the report: the entire line executes exactly as it was written.